When someone clicks an item in a picker widget or a button in a confirm widget, the conversation has to learn what they chose. The templates in the `build-mcp-app` skill of the `mcp-server-dev` plugin handle this by sending a text message with the user role from the click handler. In the picker, `it` is the clicked item:

```javascript
app.sendMessage({
  role: "user",
  content: [{ type: "text", text: `Selected: ${it.id}` }],
});
```

The method that does this is `sendMessage` on the ext-apps `App` object.